An analyst groups her company's code-repair sessions by project and by finding, and a batch of older rows lands in an empty bucket. Nothing was lost in her export; those events never held the values.

Her data comes from the `claude_code_security_vulnerability_fix_session_created` activity in the Compliance API feed, `GET /v1/compliance/activities`, which records a Claude Code remediation session created for a Claude Code Security finding. Two of its fields are optional strings that may be null. `finding_id` is the tagged ID of the finding that the session was created for, and `scan_project_id` is the tagged ID of the scan project that the finding belongs to. Both are omitted from some events, such as those recorded before the fields were introduced.

`scan_id` and `session_id` aren't optional on this activity, so her report can fall back on them when the other two are missing.